Marcus, a junior associate on secondment to an in-house team, has a gap analysis full of tidy statute and guidance references. He is about to paste several into a memo for the board and wonders whether they can go in as they stand.

They need checking first. The reg-gap-analysis skill in Anthropic's claude-for-legal repository carries the warning "Cite check before relying on this." It states that an AI model generated the citations and that they have not been verified against primary sources. The warning covers every type of citation: statute, regulation, delegated act, guidance or case.

Before relying on any of them, Marcus should run a verification pass in a legal research tool, such as Westlaw, CourtListener or his firm's platform. He is checking three things for each one: accuracy, currency and subsequent history.